**Checking whether a request message is from the assistant in C# (Claude API, v12 to v13)**

Comparisons on a message's role need one edit when a C# project moves from `Anthropic` v12 to v13. The right-hand side used a `Role` enum, and neither `Anthropic.Models.Messages` nor `Anthropic.Models.Beta.Messages` defines one any more.

```csharp
// Before (v12)
if (message.Role.Value() == Role.Assistant) { }

// After (v13)
if (message.Role.Value() == MessageParamRole.Assistant) { }
```

The property itself is still readable on the message. Its value is now a `MessageParamRole`, or a `BetaMessageParamRole` if the message is a beta one.